The "Where to start" portion of "Claude for Security Leaders: Cyber 101 Virtual Workshop with Tenex," a session from Anthropic and Tenex, deals with how a security team should take its first steps. It explains the reasons for beginning with one important app that the team can fix fast. It also covers the questions that decide which security finding goes first.